**Forcing a truncated reply to exercise retry code**

An app that requests JSON from the Claude API with structured outputs should retry at a higher limit when a reply is cut off, and that path can be triggered on purpose. Give the first request far too little room, then watch whether the app tries again instead of using the partial JSON. The way to do this is to set `max_tokens` to 20 on that first request. Restore the original number afterward so that normal requests aren't truncated.